Centralized Management changes who enables the Compliance API for Claude Enterprise. Ordinarily the step belongs to the primary owner, who enables the Compliance API for every linked organization at once. Under Centralized Management, a parent organization owner does it. The parent organization is the Claude Enterprise organization that centralizes identity across the organizations linked beneath it, so the person to ask is an owner at that level.